PKCE with the authorization code grant, and the absence of any client secret, are two properties an administrator sets up when preparing the identity provider for developers who log in from a shell. On a self-hosted Claude Managed Agents server, this is the first step of terminal login setup, done before `login_client_id` is added to the settings file. The kind of application registered with these properties is the native application, also known as a "public" one.